Priya, a backend developer at a payments startup, answers her agent's tool calls with a long if/elif chain that grows with every new database lookup. She also isn't sure where the "ask a person" step belongs in it.

The Claude Cookbook fraud-review agent, built on Claude Managed Agents and MongoDB Atlas (published June 22, 2026, in Python), uses a dispatch table instead. A `HANDLERS` dict in the host application, the process that holds the database connection, maps each data tool's name to a function that takes the tool input:

```python
HANDLERS = {
    "verify_mandates": _verify_mandates,
    "get_transaction": lambda inp: tool_get_transaction(coll, inp["transaction_id"]),
    "hybrid_search_similar_frauds": _hybrid,
    "detect_fraud_ring": lambda inp: tool_detect_fraud_ring(coll, inp["account_id"]),
    "record_decision": _record,
}
```

Here `coll` is the `pymongo` collection, and the named functions are host-side helpers. The agent has six custom tools, but only five appear in the dict. `escalate` has no entry, because that call pauses for a human reviewer rather than running a function.